`type` is the block property to test before reading `->text` from a Claude API response in the Anthropic PHP SDK. Looping over `$message->content` and echoing only blocks whose `type` is `'text'` skips thinking and tool use blocks safely:

```php
foreach ($message->content as $block) {
    if ($block->type === 'text') {
        echo $block->text;
    }
}
```

Placing `break;` right after the `echo` stops the loop at the first text block.